The 2026 State of AI Agents Report names three kinds of work that require more compute but deliver outsized returns when done well: complex code generation, multi-step research synthesis and detailed document analysis. The report lists them while arguing that capability matters more than cost in enterprise AI, and that return on investment should be judged by business outcomes instead of token costs.